**`audit_retention_days` and `spend_retention_months` (Claude apps gateway)**

These two optional fields in the `admin` block of a Claude apps gateway's `gateway.yaml` set how long records are kept. `audit_retention_days` defaults to `365`, and older `admin_audit` rows are swept. `spend_retention_months` defaults to `13`, and `spend` counter rows older than that are swept. Thirteen months keeps a full year plus the current partial month, which supports year-over-year reporting.

```yaml
admin:
  audit_retention_days: 365
  spend_retention_months: 13
```